Error code `storage_not_attachable` has two ordinary causes when you attach an Amazon S3 bucket to a workspace with the Claude Admin API under Enterprise Frontier Safeguards (beta). Either the bucket isn't activated, or `external_storage_id` doesn't name External Storage, Anthropic's record of your bucket, in your organization. Activate the bucket or fix the ID, then resend. Any other reason in the error's `message` is a matter for your Anthropic account team. Activation in the Python SDK looks like this:

```python
client = anthropic.Anthropic()

storage = client.beta.organization.external_storage.activate(
    "estrg_01SDCCSbTxrXDpWc1phhtcfK"
)

print(f"status: {storage.status.type}")
```